**Parsing thread errors without assuming a code exists**

An error handler for the Claude Messages API's beta message threads has to cope with 400 responses that carry no code at all. Two examples are a continue request with no `previous_message_id` and a continue request that includes `system` or `tools`. When a code is present, it is nested under `details`, as in this fragment from a request with too many cache breakpoints:

```json
"details": {
  "error_code": "thread_unsupported_request",
  "unsupported": ["cache_control"]
}
```

The full path to check is `error.details.error_code`.